**Q: I assume connecting Claude to Softr is all-or-nothing, with full control of everything. True?**

That's mistaken. When you connect the Softr connector, you choose the access level per workspace, and there are three options: read-only, edit, or full access. Because the choice is made for each workspace, one workspace could be read-only while another allows edits. On top of that, every action Claude takes through the connector runs with your own permissions in Softr. Both points come from Softr's listing in the Claude marketplace.